**The header name list under Request headers**

In Claude's **Add custom connector** dialog, which adds a remote MCP server by URL, the **Request headers** area has a list of header names. It offers standard authentication and routing names such as `authorization`, `x-api-key`, and `x-auth-token`, and every connector can use these. The **Custom header** choice lets you type a name that isn't listed, but Anthropic must have approved that name before Claude sends it to a third-party server.